Analysts at a real estate data firm want to try out agents without writing code. The developer who runs the firm's agent server is about to build a small internal web app with a login page, a form for defining agents, and a button to start a run.

Self-hosted Claude Managed Agents, in which you host the service and the sandboxes on your own infrastructure, includes a console for this purpose. The console is a webpage at the server's own address. People sign in through your identity provider, and once signed in they can create agents and run sessions.

The developer can point the analysts to the address of the firm's `cma-server` and let them sign in through the firm's identity provider. The firm's own applications and scripts continue to reach the same server with the SDK or the `ant` CLI.